**Q: I installed the Zoom plugin for Claude and noticed something called `/build-zoom-virtual-agent`. What is it for?**

It is the reference skill for Zoom Virtual Agent. The Zoom plugin is a partner-built Claude plugin in Anthropic's GitHub repository anthropics/knowledge-work-plugins, and it helps with planning, building and debugging Zoom integrations. The skill's name is `build-zoom-virtual-agent`, and it is defined in `partner-built/zoom-plugin/skills/virtual-agent/SKILL.md`. Its description says to use it after routing to a virtual-agent workflow, so it supplies background once the work is known to involve Virtual Agent. The kinds of work it names are implementing web embeds, Android or iOS wrapper integrations, knowledge-base sync, lifecycle handling and troubleshooting.